`url_sources` holds one key per allowed URL origin in a Claude API web fetch tool definition, and it is optional. Each key starts out as `{"type": "all"}`. The `user_input` key, for URLs in user messages, takes only `"all"` or `"none"`. The `client_tool_results` and `server_tool_results` keys accept those two values plus an `"only"` or `"except"` filter that names tools. Four tool versions support the parameter: `web_fetch_20250910`, `web_fetch_20260209`, `web_fetch_20260309`, and `web_fetch_20260318`.

```json
{
  "type": "web_fetch_20250910",
  "name": "web_fetch",
  "url_sources": { "server_tool_results": { "type": "none" } }
}
```